**Q: One model I want isn't on the global endpoint. Do I have to give up `CLOUD_ML_REGION=global` for all of Claude Code?**

You can keep it. Claude Code on Google Cloud's Agent Platform (formerly Vertex AI) accepts per-model region overrides through `VERTEX_REGION_CLAUDE_*` variables, so `global` remains the general setting while individual models go to a specific region:

```bash
export CLOUD_ML_REGION=global
export VERTEX_REGION_CLAUDE_HAIKU_4_5=us-east5
export VERTEX_REGION_CLAUDE_4_6_SONNET=europe-west1
```

Most model versions have such a variable, and Claude Code's environment variables reference lists them. To find out which models support global endpoints and which are regional only, look them up in the Agent Platform Model Garden at https://console.cloud.google.com/vertex-ai/model-garden.